Balancing cost against quality on a Claude 4.6+ model does not call for picking a reasoning budget by hand. The developer sets the `effort` parameter of the Claude API to control that trade-off, and Claude works out dynamically whether to reason and to what extent. The mode that hands those choices to Claude is adaptive thinking, recommended for Claude 4.6+ models and requested in the Anthropic Go SDK with `anthropic.ThinkingConfigParamUnion{OfAdaptive: &adaptive}`.